`web_search` and `web_fetch` are the two web tools in the Claude Managed Agents prebuilt toolset, `agent_toolset_20260401`. They always run on Anthropic's servers. The environment type makes no difference to this: the execution location is the same for a `cloud` environment and for a `self_hosted` one, even though a `self_hosted` environment has the developer's worker run the file and bash tools.